`pending` is a provisioning status that remote sessions (those run in the cloud) can have in the Claude Compliance API, and a remote session in that status returns 404 until it starts. Local sessions, which run on users' machines, have no `pending` state at all. For that reason the 404 message `Local session not found.` has no transient form: it is never the result of a session still being provisioned.